Licensed legal judgment about a specific situation is something a tool can't provide, whereas research, organization and structure are things it does well. That distinction is the stated reason Anthropic's employment-legal plugin frames output for non-lawyers as research for attorney review and pauses before consequential steps. The plugin's cold-start-interview skill, in the claude-for-legal repository, says this framing should not be read as a disclaimer, and it argues that paying for a few well-timed hours with a lawyer usually costs less than the error would.